**Worked example: a laptop-advice agent in the Claude Quickstarts `agents` project**

The `agents` project in anthropics/claude-quickstarts sets out to show that LLMs using tools in a loop are a simple foundation from which sophisticated AI behaviors can emerge. It demonstrates the approach with the Claude API and links to Anthropic's "building effective agents" engineering article. The README's usage example puts the idea into a short script:

```python
from agents.agent import Agent
from agents.tools.think import ThinkTool

# Create an agent with both local tools and MCP server tools
agent = Agent(
    name="MyAgent",
    system="You are a helpful assistant.",
    tools=[ThinkTool()],  # Local tools
    mcp_servers=[
        {
            "type": "stdio",
            "command": "python",
            "args": ["-m", "mcp_server"],
        },
    ]
)

# Run the agent
response = agent.run("What should I consider when buying a new laptop?")
```

Two imports come first: `Agent` from `agents.agent` and `ThinkTool` from `agents.tools.think`.

The constructor then takes four keyword arguments. The `name` is `"MyAgent"`, and `system` carries the text `"You are a helpful assistant."`. The remaining two supply tools. A local tool, here an instance of `ThinkTool`, belongs in the `tools` list, while MCP servers belong in the `mcp_servers` list. Filling both gives one agent a combination of local tools and MCP server tools.

On the last line, `agent.run` receives the user's question as a string, and its result is stored in `response`.

The README calls the project a deliberately unopinionated backbone for getting started with fundamentals. From this foundation, it says, a developer can add domain-specific tools, optimize performance or implement custom response handling.